**Q: I'm about to share my API-key-protected remote MCP server with people who'll add it to Claude. What should my setup instructions include?**

A: Cover two things at minimum: the name of the request header that your server reads the credential from, and where people obtain the key. Whoever adds the custom connector in Claude enters the static credential once, so they need to know exactly what to supply. On Team and Enterprise plans, that person is an Owner entering it for the whole organization. A short note could read: "Use the header `x-api-key`, and get your key from our service," followed by the exact place your service issues keys.